**Q: In Python, I'd like exact positions down to the individual letter, and also a way to read only one rectangular area of a page. What does pdfplumber offer?**

pdfplumber's `page.chars` gives the characters on a page, each with its `text` and coordinates such as `x0` and `y0`. To limit extraction to a region, call `page.within_bbox(...)` with a bounding box, a rectangle given in the order (left, top, right, bottom), and chain `.extract_text()`. The pdf skill's REFERENCE.md in Anthropic's anthropics/skills repository shows both on a document's first page, printing the first 10 characters:

```python
import pdfplumber

with pdfplumber.open("document.pdf") as pdf:
    page = pdf.pages[0]
    chars = page.chars
    for char in chars[:10]:
        print(f"Char: '{char['text']}' at x:{char['x0']:.1f} y:{char['y0']:.1f}")
    bbox_text = page.within_bbox((100, 100, 400, 200)).extract_text()
```